`count(distinct id) >= 10` is the firing condition of the sample Security posture burst rule, which flags one person making more attestation changes in a short time than is usual for your organization. It runs over Compliance API Activity Feed activities:

```sql
type == "org_security_control_attestation_updated"
AND actor.type == "user_actor"
| group by organization_uuid, actor.user_id over a sliding 1 hour of created_at
| where count(distinct id) >= 10
```

Both the 10 and the 1 hour are examples to replace based on your own activity. Deduplicate by `id` before any rule counts activities.